**Q: TypeScript, Claude `toolRunner`. Is there a separate streaming method?**

You keep the same method and pass a parameter. In the TypeScript SDK, the tool runner (a beta helper that executes your tools and handles the back-and-forth with Claude) streams when the object given to `client.beta.messages.toolRunner` includes `stream: true`. In this example, `calculateSumTool` is a tool you defined with the SDK helpers:

```typescript
const client = new Anthropic();

const runner = client.beta.messages.toolRunner({
  model: "claude-opus-5-6",
  max_tokens: 1024,
  messages: [{ role: "user", content: "What is 15 + 27?" }],
  tools: [calculateSumTool],
  stream: true
});
```

From then on, each item the runner yields is a `BetaMessageStream`, which you iterate to get the events of that turn.